Marta runs IT for a small architecture studio. Before she spends an afternoon installing software on a designer's older laptop, she wants to know whether the machine can do the work at all. The studio plans to use Claude Desktop on third-party (3P), which is the standard Claude Desktop application plus a managed configuration that activates third-party inference mode. For tasks, where Claude works with files and tools on the user's device, the app runs a virtual machine locally.

The Claude Desktop readiness check answers her question. It is a small standalone program that confirms whether a device can run Claude's virtual machine, and she can run it before Claude Desktop is installed. The check itself needs no installation and no sign-in, so Marta only has to download the version for the laptop's platform and run it.